``a `tool_result` for a call made by a program`` is part of a 400 `invalid_request_error` message in the Claude Messages API. It concerns programmatic tool calling, where code that Claude wrote makes the tool call. A call of that kind can't be async, so the error is raised when its result has `status: "running"`. The correction is to send a final result where the running result was.